**`include_partial_messages` (Claude Agent SDK for Python)**

`include_partial_messages` is a `bool` field of `ClaudeAgentOptions` with a default of `False`. Turning it on includes partial message streaming events in what the SDK yields. Each of these events arrives as a `StreamEvent` message in the same iterator that carries the conversation's other messages, such as the one that `query()` returns.

```python
import asyncio
from claude_agent_sdk import query, ClaudeAgentOptions


async def main():
    options = ClaudeAgentOptions(include_partial_messages=True)
    async for message in query(prompt="Explain this repo", options=options):
        print(message)


asyncio.run(main())
```